**Q: My understanding is that the Claude API text editor tool edits files on Anthropic's servers and I get the changed versions back. Correct?**

That's not how it works. The text editor tool is client-side. Anthropic defines the tool (its name, its schema and how Claude uses it), but Claude views, creates and edits files through your implementation. Each operation arrives as a tool call, and your harness, the code in your application that handles those calls, performs it on the files. Choose this tool whenever Claude needs to read or edit files. Anthropic provides a reference implementation to build from. The Anthropic-hosted option with file handling is a different tool: code execution, a server-side container with built-in file and bash sub-tools.